**Authenticating a curl request that creates a Bedrock agent**

AWS credentials authenticate a curl request that creates a Claude Managed Agents agent on Amazon Bedrock (beta). Three values come from the environment, `AWS_ACCESS_KEY_ID`, `AWS_SECRET_ACCESS_KEY` and `AWS_SESSION_TOKEN`, and `AWS_REGION` supplies the Region. Only a caller that signs in as an IAM role can create an agent. The arguments that apply the credentials to `POST /anthropic/v1/agents` are:

```bash
--aws-sigv4 "aws:amz:$AWS_REGION:bedrock" \
--user "$AWS_ACCESS_KEY_ID:$AWS_SECRET_ACCESS_KEY" \
-H "x-amz-security-token: $AWS_SESSION_TOKEN"
```

This signing method is AWS SigV4.